Three checks prepare an existing Messages API domain list for an agent in Claude Managed Agents (Beta, header `managed-agents-2026-04-01`). Count the entries and keep each list to 64 or fewer, confirm that every domain is ASCII, and remove paths from the domains intended for `web_fetch`. Once the list passes, it goes on the `web_search` or `web_fetch` entry of the agent toolset under the field name it already had, `allowed_domains` or `blocked_domains`.